**`ANTHROPIC_BEDROCK_REGION_PREFIX=global`**

Setting `ANTHROPIC_BEDROCK_REGION_PREFIX` to `global` makes Claude Code try `global.` inference profiles first for its default models on Amazon Bedrock. Use it when your account has `global.` profiles enabled but your AWS region would lead Claude Code to a geography-specific prefix.

Bash or Zsh:

```bash
export ANTHROPIC_BEDROCK_REGION_PREFIX=global
```

PowerShell:

```powershell
$env:ANTHROPIC_BEDROCK_REGION_PREFIX = "global"
```

In a `us-*` region, the primary model then resolves to `global.anthropic.claude-opus-5-6` instead of `us.anthropic.claude-opus-5-6`. AWS GovCloud regions ignore the variable.